No error in the response doesn't prove that schema-constrained output from Claude Haiku 5.5 is what the developer expected. The result may hold an empty or invalid value where the root-schema reference `"$ref": "#"` sits outside `$defs` and `definitions`, may lack an optional property that Claude skipped, or may capitalize an `enum` or `const` string differently from the schema. All three are silent behaviors of structured outputs on Claude 5.5 and earlier models and on Claude Mythos Preview, none of which ever ends a response with the `schema_enforcement_failed` stop reason.